Tomás builds an agent that works through an insurance broker's quoting screens. The job calls for careful thinking about what to do next, but he doesn't want to give up precise aim to get it.

Claude Opus 4.7 is the option that Anthropic describes for that pairing. In testing reported in its May 13, 2026 guide "Best practices for computer and browser use with Claude," Anthropic found Opus 4.7's clicking precision roughly on par with Claude Sonnet 4.6, narrowing the gap it had seen between Sonnet 4.6 and Opus 4.6. Opus 4.7 also accepts larger images, up to 3.75 megapixels against 1.15 for the 4.6 family, so screenshots need less downscaling in the first place. Anthropic says this makes Opus 4.7 a strong choice when a developer wants Opus-level reasoning paired with strong click accuracy. Images above its limits are still downscaled internally.